**I want to point a strong model at our Claude API eval now and then to check the labels. What do I feed it, and what exactly do I ask?**

Give it three things to read: the cases, the rubric, and a few graded transcripts. A few is enough for this check; it doesn't call for every transcript.

Then ask one question: where would a reasonable person disagree with the label? A prompt along these lines works:

> Read these cases, this rubric and these graded transcripts. Where would a reasonable person disagree with the label?

Repeat the review periodically rather than once, whether or not the eval's last audit turned up problems.